**Can the Inference hooks endpoint be `localhost` or an IPv6 address?**

*Just for a quick test. What happens if I try?*

It fails. Inference hooks, available to Claude Enterprise organizations, report `DlpWebhookDisallowedAddressError` when the URL's host is `localhost`, an IPv6 address, or a private or internal IP address. That error counts toward the circuit breaker, which halts enforcement after sustained server failures. Shadow mode, where denies block nothing, is the exception: no error counts there.

A different URL mistake has its own type. If the URL can't be parsed, or isn't `https://` on port 443, you see `DlpWebhookBlockedError`. Anthropic sends no request in that case, and the breaker is unaffected.

Putting a hostname in front of such an address doesn't help. The failure then appears as a transport error, `DlpWebhookTransportError`.